**What was in 1.15.0 of the PHP SDK? Any features, or only errors?**

Only error codes. Version 1.15.0 of the Anthropic PHP SDK (anthropic-sdk-php), released on 2026-11-30, added `api_key_requester_unconfirmed` to the Admin API and `user_profile_cleared` to workspace updates. It also added error codes for size limits on the cost report. The release is relevant if your PHP code calls the Admin API, updates workspaces or pulls cost reports, and you want its error handling to cover these cases. Those codes are part of the library from 1.15.0 onward.